A computer science student is finishing a recipe-sharing app for a class project. She has just written the rules that decide who may read or change each recipe, and she wants them checked before her demo. Some settings of the project itself also still need attention.

Her app is built on Google Firebase, where such access rules are called security rules. The Firebase plugin for Claude Code provides security rules validation, and it also provides project configuration tools for Firebase projects. Both appear in the plugin's listing in the Claude plugin marketplace, alongside its database, authentication and messaging capabilities. The plugin connects Claude Code directly to Firebase, so she can do both jobs from her development environment. She installs it, Claude Code gains access to the Firebase tools automatically, and she asks in her own words for the rules to be validated.